The Breezing connector links Claude to Breezing, a crypto accounting product, through Breezing's Public API. This is the same API that a team uses behind the Breezing dashboard. With the connector added, Claude can list eight kinds of records held in Breezing: companies, wallets, transactions, balances, contacts, rules, reports and tasks.